**The HIPAA configuration and LLM gateways in Claude Code**

The HIPAA configuration is not available to Claude Code sessions that go through an LLM gateway, meaning a service that receives Claude Code's requests and relays them to an upstream model provider. Eligibility for the HIPAA configuration depends on how developers sign in and connect to Claude Code. Certain sign-in and connection methods qualify, and a session routed through a gateway is not one of them.